**`initialize()` and the egress fence check in srt on Windows**

`initialize()` in the alpha Windows implementation of Anthropic Sandbox Runtime (srt) verifies the egress fence, the network filters that block the sandbox account's direct connections. It runs the check under the write-restricted token that sandboxed commands use, and fails if the probe is not blocked. A pass is remembered for the rest of the process. Two events end that memory: the sandbox account changing through a re-install, and a session asking for the other loopback mode by way of `network.allowLocalBinding`.